Anthropic approves sets of capabilities or exemptions for the entity behind a user profile, and the Claude API's beta User Profiles API calls each such set a program. The list of programs can grow, so code that reads a profile's standing should skip over any unfamiliar key. The object that reports how a profile stands, program by program, is `BetaUserProfilePrograms`.